A proxy log line reading `refused inner TLS handshake` on a Claude Enterprise MCP tunnel carries a `tunnel_domain` value. Compare that value with the tunnel's page, which an Owner opens from **Organization settings > Tunnels** in claude.ai. If the two differ, follow the procedure to correct the wrong tunnel domain or ID.